**Q: Which models get that `budget:token_budget` tag, and where in the request does it go?**

Only Claude Sonnet 4.5 and Claude Haiku 4.5 get it. They are the models with context awareness, meaning they track their remaining context window during a conversation. The Claude API injects the tag into the system prompt of every request to state the total window:

```xml
<budget:token_budget>200000</budget:token_budget>
```

You never send it yourself, and there is nothing to enable. No other model receives it; to give a model an explicit budget, use task budgets (beta) on a model that supports them. Claude Sonnet 4.5 is retired on Anthropic-operated platforms, while partner-operated platforms set their own retirement schedules.